Drafting an email needs no sign-off in a skill built for Anthropic's Small Business plugin, but sending it does. The same split runs throughout: reading, computing, drafting and creating internal files proceed without asking. The owner must approve sending anything a third party sees, spending on orders, payments or ad budget, publishing posts, listings or public content, deleting or overwriting anything unrecoverable, and committing to dates, prices or scope. These checkpoints are called approval gates, and `skill_authoring.md`, the plugin's authoring reference, defines where they belong.